# Worked example: what an upgrade from 0.124.0 to 0.127.0 of the Anthropic TypeScript SDK brings

A team pinned to version 0.124.0 of the Anthropic TypeScript SDK has five wishes and wants to know how far to upgrade. Each wish is matched to a release below.

1. **Mount a public GitHub repository in a Managed Agents session without supplying an `authorization_token`, and use auto mode tool permissions.** Both were added in 0.125.0 on 2026-09-10.
2. **Use `url_sources` on the web fetch tool and handle its `content_too_large` error code.** The error code dates from 0.125.0, but `url_sources` came later, in 0.126.0 on 2026-09-15. The running minimum is now 0.126.0.
3. **Let the bundler discard SDK code that the app never uses.** Version 0.126.0 set `"sideEffects": false` so that unused modules can be dropped, and marked classes as pure so that unused classes can be dropped too.
4. **Try compaction.** The compaction parameter and signed compaction blocks were part of 0.126.0 as beta features. That version also carried beta `thinking_mismatch_allowed` entries for `input_transformations`, plus enum types for the data-residency geo fields of workspaces.
5. **Call `compactBeforeNextTurn()` on the tool runner.** The method first shipped in 0.127.0 on 2026-09-18, which raises the minimum once more.

**Result.** Version 0.127.0 satisfies all five wishes.

**A sixth request.** A teammate then asks to begin tool calls while the reply is streaming. That option is outside the chosen range: it was added in 0.129.0 on 2026-09-28, so accepting the request moves the target to 0.129.0.